`tax-prep`, a skill in Anthropic's small-business plugin, sets two firm limits on Claude: it is not to give tax advice, and it is not to file anything, ever. Each output of the skill is preparation material for a CPA (certified public accountant), and its header has to say so. The wording the skill prescribes for opening every deliverable is "Prepared for review by your accountant — not tax advice."